**How much of my working cURL command for the Claude Messages API changes when I turn on a beta feature? A full example would help.**

On the header side, you add one line, `anthropic-beta`, to the usual three. Here it enables refusal fallbacks, a beta feature that re-runs a request on a fallback model when safety classifiers decline it on Claude Fable 5.2:

```bash
curl https://api.anthropic.com/v1/messages \
  -H "Content-Type: application/json" \
  -H "x-api-key: $ANTHROPIC_API_KEY" \
  -H "anthropic-version: 2026-10-21" \
  -H "anthropic-beta: server-side-fallback-2026-07-01" \
  -d '{
    "model": "claude-fable-5-2",
    "max_tokens": 16000,
    "fallbacks": [{"model": "claude-opus-4-8"}],
    "messages": [{"role": "user", "content": "Hello"}]
  }'
```

This feature is unavailable on Amazon Bedrock, Vertex AI and Microsoft Foundry, and the Batches API rejects `fallbacks`. A key scoped to the whole organization additionally requires `anthropic-workspace-id` on a Messages call like this one.